A Python developer holding an agent ID and an environment ID from the Claude Console can start a session with a single SDK call. The agent ID goes under the keyword `agent`, while the environment ID goes under `environment_id`. In Claude Managed Agents (beta), the Python SDK method that accepts them is `client.beta.sessions.create`:

```python
session = client.beta.sessions.create(
    agent="agent_01J8XkN5uT3vHpLqRfWdY2",
    environment_id="env_01K2mPsT7hNwR4jXuLvCqD8",
    title="My first session",
)
```